**Decision guide: does the Swift LSP plugin fit your setup?**

The Claude plugin marketplace lists Swift LSP as a plugin for Claude Code. The questions below match common situations to what the plugin offers.

*Do you write Swift with Claude Code?* That is the case the plugin addresses. Swift LSP connects Claude Code to SourceKit-LSP, the Swift language server from Apple, and the result is code intelligence for Swift projects.

*Is your project managed with Swift Package Manager?* The plugin works with Swift Package Manager projects.

*Does your code involve a C-based language as well as Swift?* Cross-language support for Swift and C-based languages is part of what the plugin provides.

*Are you on macOS or Linux?* An installation route for Swift is given for each of the two:

| Operating system | Where Swift comes from |
|---|---|
| macOS | Xcode |
| Linux | swift.org |

*Do you already have Swift installed?* If so, you also have the language server, since SourceKit-LSP is bundled with the Swift toolchain. If not, installing Swift by one of the routes in the table is the prerequisite, and the server needs no installation of its own.

*Will you have to launch the server yourself?* You will not. After Swift is installed, you open any Swift project, and SourceKit-LSP activates automatically as you work with .swift files.